A code reviewer who flags every access to an underscore-prefixed name from the Anthropic Python SDK is mostly right: unless documented otherwise, properties, methods and modules with an `_` prefix are private. The review rule needs an exception for the property that stores a request's ID, though. That property, `_request_id`, is public, so a line like `print(message._request_id)` on the object returned by `client.messages.create()` is a supported use.